The `## Business context` block of Anthropic's Small Business plugin holds three locale fields, which the `smb-onboard` skill captures. Their format is defined in `skills/smb-onboard/reference/onboard-checklist.md`:

```
- **Country:** <ISO 3166 two-letter code, e.g. GB, AU, NZ, US, CA>
- **Currency:** <ISO 4217 code the business invoices in, e.g. GBP, AUD, USD>
- **Financial year end:** <day and month, e.g. 30 June, 31 March, 31 December>
```

Country is a two-letter ISO 3166 code, Currency is the ISO 4217 code used for invoicing, and Financial year end is written as a day and a month.